Leila maintains a report that labels each Slack channel setting as "set here" or "passed down from above". Her script treats every non-null value as the channel's own, and the labels went wrong once she began requesting the resolved values.

With Claude Tag's Get Slack Channel endpoint (`GET /v1/organizations/claude_tag/slack_channels/{id}`, in beta on the Claude API), the right signal is the `sources` object. Whether or not the request includes `include_inherited=true`, `sources` names the settings level that each value comes from. A caller tells the channel's own value from an inherited one by its source, not by whether the value is null. Leila should drop the null check and read the member of `sources` matching each setting, for example `sources.model` for the `model` setting.